# Decision Guide: Which Zoom Meeting SDK Video Helper Fits the Job

The Zoom plugin's Windows Meeting SDK guide (`video-advanced.md` in anthropics/knowledge-work-plugins) lists three sub-helpers of `IMeetingVideoController`, which it calls "Level 3" helpers. The choice depends on what the app has to change and on the platform it targets.

**Does the app need to move someone else's camera?**
Use `IMeetingCameraHelper`, which handles remote PTZ (Pan-Tilt-Zoom) control and is the only cross-platform helper of the three. The method depends on the motion:

- Panning uses `TurnLeft` or `TurnRight`.
- Tilting uses `TurnUp` or `TurnDown`.
- Zooming uses `ZoomIn` or `ZoomOut`.

All six accept a range of 10 to 100 and default to 50. Choose a higher number for faster or larger movement.

**Does the app need to arrange videos in gallery view?**
Use `ISetVideoOrderHelper`, provided that the platform is Windows. It sets the order as a batch, through a transaction:

1. Call `SetVideoOrderTransactionBegin()`. Any previously prepared order is cleared at this point.
2. Call `AddVideoToOrder(userId, position)` for every user to be placed.
3. Call `SetVideoOrderTransactionCommit()`.

Compare the `SDKError` returned by the begin call and by the commit call with `SDKERR_SUCCESS`. Before choosing this helper, check that the layout fits within its limit of 49 positions. Positions count from 0, which is the gallery's first slot.

**Does the app need to control its own camera device?**
Use `ICameraController`. It acts on the local camera and is also restricted to Windows.

**Is the target platform something other than Windows?**
Then `IMeetingCameraHelper` is the one helper of these three that applies.